Back from lunch, Callum restarted his tunnel and got a different URL. He updated it in the MCP Inspector web client, yet the payment notifications he subscribed to that morning are not arriving.

In the Inspector's Events tab, webhook subscriptions can use the Inspector's own receiver, reached through a public `https` address. Changing that address does not move existing subscriptions. Callum has to unsubscribe and subscribe again, and the subscribe form's **Use the Inspector's receiver** fills in the callback for him.

That option depends on an address being set, through `--webhook-public-address`, `MCP_WEBHOOK_PUBLIC_ADDRESS` or **Client Settings → Webhook receiver (Events)**. Until one is set, the form shows **Set a public address…** in its place. The Events tab requires a modern-era connection to a server that declares the Events extension.